**Comparing the four commands of the Opsera DevSecOps plugin**

The Opsera DevSecOps plugin in the Claude plugin marketplace has one slash command for each of its analysis tools. As the plugin's listing describes them, they differ in what they examine and in what they return.

| Command | Purpose | What it covers | Distinctive output |
|---|---|---|---|
| `/architecture-analyze` | Risk-focused review of system design | Auth routes and failure modes | Quantified architecture diagrams |
| `/security-scan` | Scan for vulnerabilities and secrets across the codebase | SAST, container security, infrastructure-as-code checks, secret detection | Findings on vulnerabilities and secrets |
| `/compliance-audit` | Evidence-based compliance auditing | SOC2, HIPAA, PCI-DSS or ISO 27001 | Remediation roadmaps |
| `/sql-security` | Detection of SQL injection risks and PII exposure | Also privilege escalation risks | AI-powered auto-fix suggestions |

SAST stands for static application security testing, which analyzes code without running it. PII is personally identifiable information.

The first two commands work at different levels. `/architecture-analyze` considers how a system is designed and how it can fail, while `/security-scan` searches the codebase itself for vulnerabilities and secrets, including container and infrastructure-as-code checks.

The other two are defined by their subject. `/compliance-audit` measures the codebase against an external standard by mapping it to a regulatory framework, and it then lays out a roadmap for remediation. `/sql-security` concentrates on SQL. It looks for injection risks, exposed PII and privilege escalation risks, and it offers auto-fix suggestions generated with AI.